No code should be written until a design plan has been confirmed as relatively unique, and the code then follows the revised plan. To reach that point, Claude is instructed to compare the plan with the brief and test it by working through a similar prompt, checking whether the result lands somewhere similar. Parts that turn out to be generic defaults get revised, and Claude is to say what it changed and why. This review is the second of two passes in the frontend-design skill, published in anthropics/claude-plugins-official on GitHub.